**Q: `unread-ceiling` and `direct-call` in `hipaa-default`: what do they do?**

A: Both are rules of `hipaa-default`, the Claude Code mod for organizations under HIPAA, and both hook the `tool.check` event, as the `blocked-tool` rule does. `unread-ceiling` applies where `isCeilingUnread` is set, meaning the call could not be matched against the deny rules in managed settings. It refuses the same callers as `blocked-tool`: a person's mod, a built-in mod, and a settings `mcp_tool` hook not known as the organization's. `direct-call` applies where `op` is set, which is the field naming a mod's file or process call. It refuses such a call from a person's mod by those two rules, `blocked-tool` and `unread-ceiling`.